Adapting a dynamic workflows prompt to a new domain in Claude Managed Agents (beta) comes down to answering two questions: which big jobs need many agents, and which small jobs can the agent do alone? For a code agent the big job might be scanning a whole repository, and for a research agent, checking many sources. For contracts, the threshold is "more than a few contracts", which start a run that reads them in parallel and combines the findings, while "one or two contracts" get reviewed without a run. Both answers go into the line of the `system` prompt that says when to start a run.